Step 4's re-probe gives one cheaper cell a second chance in an eval-driven cost-reduction search for a Claude app. A cell is a pairing of model tier and effort level, and the incumbent is the cell currently chosen. After the prompt has been cleaned up, one neighbor "down-left" of the incumbent is tested again. That neighbor is either the same model at one effort notch lower, or one tier lower at the effort that just passed. Earlier failures of such cells expire when the prompt changes.